**`effort` in Claude Code hook input**

`effort` is an object in the JSON that Claude Code passes to a hook, a handler run automatically at a lifecycle event. Its `level` is the effort level setting when the hook runs: `"low"`, `"medium"`, `"high"`, `"xhigh"` or `"max"`. That includes a skill's, subagent's or `ultrathink` level. The field is present for `PreToolUse`, `PostToolUse`, `Stop`, `SubagentStop` and other events with a tool-use context, on models with effort. `$CLAUDE_EFFORT` holds the same level.

```json
{ "effort": { "level": "high" } }
```